**Claude Approvals: does a rule with a false `if` still "cover" a file?**

Usually, yes. A rule in `.claude/approvals.yml` covers a changed file when three conditions hold: the rule matches the file (its `paths` include it and no `"!"` item removes it), its `mode` is `enforce`, and it has a `verdict`. The outcome of the `if` condition doesn't affect coverage, with one exception: a condition that excludes the repository's visibility means the rule doesn't cover the file.

This is what sets covering apart from applying. A rule applies only when its `if` is true or absent, so a file can be covered by a rule that doesn't apply to it on a given pull request.